Asking whether users would be surprised by a piece of data processing is not a legal standard, yet it is useful when preparing a Privacy Impact Assessment. That is the position taken by pia-generation, a skill in the privacy-legal plugin from Anthropic's claude-for-legal GitHub repository. Among its questions about what could go wrong, the skill puts this one to the product team and labels it the "creepy test."